To make a long wait less opaque, a grant-writing tool draws a live timeline of the helpers working on a proposal in a multiagent Claude Managed Agents session. Two oddities appear: a row for something that is no helper, and a main row that never closes.

Both follow from how the thread webhooks are defined. In a multiagent session, a coordinator opens child threads for subagents. `session.thread_created` fires when the coordinator opens a new subagent thread, and also when the session's advisor is being consulted, which accounts for the extra row.

`session.thread_terminated` covers child threads only. It fires when a child completes its work or when the thread is archived. The primary thread never reports through it; its end surfaces as `session.status_terminated`, on completion or on error. The timeline's endpoint needs a subscription to all three types and should close the main row on `session.status_terminated`.